**Q: Has Anthropic studied how people actually verify what Claude gives them? I'm curious whether my habits are typical.**

It has, in the "Anthropic Education Report: How people check Claude's work", part of Claude Academy's AI Fluency collection. The report asked 129 Claude Academy participants what discernment looks like when they work with Claude. Three findings stood out. Checking Claude's work usually meant verifying it against something external. The biggest barrier was a lack of domain expertise. And errors that people caught too late prompted them to form new discernment habits. You can compare your own practice with those three patterns.